**Q: I've deployed the macOS and Windows exports of Claude Desktop on 3P before. What is the JSON config option for?**

The **JSON config** export from Claude Desktop's in-app configuration window for third-party (3P) inference has four uses:

- It serves as the Linux configuration file.
- It is the response body for a bootstrap server, a server that supplies the configuration to the app.
- It can be imported into the Enterprise Admin Console.
- A user can load it with **Import configuration…** on a device without MDM (mobile device management).

The exported file holds your API key in plain text, so handle it as you handle the key itself whenever you store or send it.